**I heard the first audit of the toml 0.10.2 inventory in Anthropic's code-migration-kit-with-claude-code didn't overturn a single row. Is that right, or did some get thrown out?**

That's right. In skeptic round 1 of the inventory audit, from the kit's first dogfood run migrating toml 0.10.2 from Python to TypeScript, all 20 of the 20 inventory rows were confirmed and 0 were refuted. The round still produced corrections, but the notes in `examples/run1-toml/audit-notes.md` describe them as "applied to evidence quality, not types." Examples include wrong line citations in decoder rows, a false "misbehaves identically" claim on the encoder.py:197 row, and a citation on the encoder.py:302 row to a rulebook row that did not exist.